`client.messages.create` in the Anthropic Python SDK can request a presentation built with `pptx`, a pre-built Agent Skill (a folder of instructions, scripts, and resources that extends Claude). The call below sends the request to `claude-opus-5-6`, names the Skill in `container`, and supplies the code execution tool that Skills require.

```python
client = anthropic.Anthropic()

response = client.messages.create(
    model="claude-opus-5-6",
    max_tokens=4096,
    container={
        "skills": [{"type": "anthropic", "skill_id": "pptx", "version": "latest"}]
    },
    messages=[
        {"role": "user", "content": "Create a presentation about renewable energy"}
    ],
    tools=[{"type": "code_execution_20250825", "name": "code_execution"}],
)
```